**What happens in the On-Call Kit if we don't have one of the tools connected, say no pager at all?**

The missing piece gets written down along with its consequences. Anthropic's On-Call Kit (anthropics/oncall-kit) maps capabilities such as `metrics`, `logs` and `pager` to real tools in `STACK.md`, and the template for that file includes a section titled Gaps. It lists anything unbound and what degrades without it. The template's own example covers your case: with no `pager` connected, the paging routine is skipped, and page-severity incidents fall back to @-mentioning the escalation contact, shown as the placeholder `{{@escalation}}`, per `ONCALL.md`.